**Limiting Claude in a channel shared across an Enterprise Grid**

Limiting Claude is the way to keep it off in a Slack channel shared across an Enterprise Grid: the channel stays in Claude Tag and is not removed. Checking the workspace's `enabled` setting before a removal isn't enough for such a channel. Removal is also less thorough here, since the shared channel's memory and other data can remain afterward. Channel removal is offered in the Claude Tag API, a beta that serves Claude Enterprise organizations only.